**Q: My read is that Claude Code subagents pay off most when the steps of a job need different mindsets, like building versus auditing. Correct?**

Yes, that matches Anthropic's CLAUDE.md guide of November 25, 2025. It says subagents, which maintain their own isolated context, work best for multistep workflows where each phase requires a different perspective. Implementation needs architectural context and feature requirements. Security review needs fresh eyes focused solely on vulnerabilities. According to the guide, separating the contexts keeps both analyses sharp.

Its example involves a payment processor. After the implementation is done, the guide suggests instructing Claude to "use a sub-agent to perform a security review of that code" rather than continuing in the same conversation.